**What does a failed project tags response from the Claude Admin API look like, and is there always a machine-readable reason?**

The project tags endpoints (beta, header `ce-project-tags-2026-10-09`) return the standard error shape. Many `400` and `403` errors also state the cause in `error.details.error_code`:

```json
{
  "type": "error",
  "error": {
    "type": "invalid_request_error",
    "message": "tags: every key must name a tag key defined in claude.ai's settings",
    "details": {
      "error_code": "unknown_tag_key"
    }
  },
  "request_id": "req_018EeWyXxfu5pfWkrYcMdjWG"
}
```

The reason isn't always there. Most other errors, including `404` errors, have no `details` object, and some `400` and `403` errors come without a code too. Check that `details` exists before reading from it, as in this Python line for a parsed response body:

```python
code = body["error"].get("details", {}).get("error_code")
```